Five kinds of step can occur in a transcript shown by the Claude API skill's hillclimb eval report: a system prompt, a user message, an assistant reply, a tool invocation and a tool's output. They are labeled `"system"`, `"user"`, `"assistant"`, `"tool_call"` and `"tool_result"` in a `role` field. Each step also has a `content` string and may add `name`, `thinking` or `attachments`. The hillclimb state schema (v2) calls this object a `Turn`.